A backend engineer named Tobias missed a week of discussion about redesigning his team's API. He knows a conclusion was reached but cannot remember whether it was in a chat thread, an email or a design document.

With Anthropic's Enterprise Search plugin, he asks once, and that single query searches all of his connected tools simultaneously. Claude first decomposes the question, then runs targeted searches across every connected source, and finally synthesizes the results into one coherent answer with source attribution, meaning it says where the information came from.

The plugin's README gives an illustration. For "What did we decide about the API redesign?", Claude finds a Tuesday thread in #engineering, a follow-up email from Sarah with the spec, and an updated design doc. It then answers that the team chose REST over GraphQL on Tuesday and that Sarah sent the updated spec Thursday.